**Which field decides whether a timed-out turn is resumable?**

The `type` of `stop_details.resumption`. It applies after a Claude Messages API response with `stop_reason: "server_timeout"`, which only requests that enable the Resumable Messages beta can receive, and which means that the API ended the request at or before its server timeout. There are two branches:

- **`available`:** resume the turn with the token found in the `stop_details.resumption` object.
- **Any other type:** this is the case where the response has no resumption token.

Compare the `type` against `available` rather than assuming a token is present. In either branch, treat the response as truncated, since `content` holds only the complete blocks.